**Returning a custom tool's output to a Managed Agents session in Rust**

Your program executes the custom tools of a Claude Managed Agents session (beta) and reports what they produce. If the call already has the `Allow` permission, execution can begin at once, using the tool's name and its `serde_json::Value` input. Those values arrive on the `AgentCustomToolUse` event, and the resulting `String` is paired with the call ID in a `user_custom_tool_result` event. `run_custom_tool` is your function, and `events` is `client.beta().sessions().events()`.

```rust
use anthropic::types::beta::sessions::events::{BetaManagedAgentsEventParams, EventSendParams};

let run = |id: &str, name: &str, input: &serde_json::Value| {
    let output: String = run_custom_tool(name, input);
    let event = BetaManagedAgentsEventParams::user_custom_tool_result(id, output);
    events.send(EventSendParams::builder().session_id(&session.id).events([event]).build())
};
run(&call.id, &call.name, &call.input).await?;
```